**A failed integrity check versus a skipped one**

Skipping the model's integrity check costs less than failing it. If the check never ran, hours can still be derived once Gate 3 (the estimator's ruling) has passed, provided the internal sheet discloses the omission. If the result shows foreign geometry, the design step counts as failed and the model yields no hours at all. The claude-for-manufacturing plugin's geometry estimate contract sets these rules for `quote-build` on the field `document_integrity.result`, where `not_checked` degrades and `foreign_geometry` blocks.